# Sprint backlog: retiring Claude Haiku 3.5 in favor of Claude Haiku 5.5

A team splits its upgrade into tickets, ordered so that discovery comes before edits.

**Ticket 1: Sort the workloads.** Separate Messages API code from agents on Claude Managed Agents. The remaining tickets apply to the first group. Agents in the second group follow the Claude Managed Agents steps for moving an agent to a new model.

**Ticket 2: Get a read-only report.** Ask Claude what would break, with no files changed:

```text
/claude-api list what breaks moving to claude-haiku-5-5. Don't edit code.
```

**Ticket 3: Apply the shared changes.** Everything required of Claude Haiku 4.5 code is also required of code that starts from Claude Haiku 3.5 or Claude Haiku 3. Claude can migrate the project with this prompt:

```text
/claude-api migrate this project to claude-haiku-5-5
```

**Ticket 4: Update tools.** Done when `code_execution_20250522` has moved to `code_execution_20250825` or later, and the text editor tool is `text_editor_20250728`.

**Ticket 5: Loosen exact matches.** Any handler that compares a tool call's string parameter character for character must accept a trailing newline.

**Ticket 6: Handle two stop reasons.** The `stop_reason` field says why a response ended. Add branches for `model_context_window_exceeded` and `refusal`. The second appears when Claude Haiku 5.5's safety classifiers decline a request. No server-side fallback exists for this model, so the ticket must define how the application responds.

**Ticket 7: Review prompts.** Prompts written for Claude Haiku 3.5 or earlier get a review as part of the move to Claude Haiku 5.5.